**Q: So DeepMind and GitHub get skipped in S&P Global's funding-digest skill because their deals sit with the parent company?**

Correct. Rule 2 of the funding-digest skill, part of the S&P Global plugin in Anthropic's anthropics/financial-services repository, says that divisions and wholly-owned subsidiaries return zero funding rounds because their capital events are tracked at the parent level. Its examples are DeepMind under Alphabet, GitHub under Microsoft and BeReal under Voodoo. Such companies are skipped for funding queries. The skill gives two ways to spot them: the `status` field from the tool `get_info_from_identifiers` shows `"Operating Subsidiary"`, and the file `references/sector-seeds.md` flags known subsidiaries with warnings.